**Q: I've built search tools before, so I expect the enterprise-search plugin has Claude explain which searches it ran, print the hits, and conclude at the bottom. Is that the intended order?**

The instructions point the other way. The summarization rules of the knowledge-synthesis skill, in Anthropic's knowledge-work-plugins repository, begin with "Lead with the answer, not the search process". They also tell Claude not to list raw results but to synthesize them into narrative, and to group related items from different sources together. If a chat thread, an email and a design document all concern the same API decision, Claude is asked to state the decision first and tell those three items as one account rather than print three separate hits.